**`429` and `503` errors from project tags endpoints**

`429` and `503` are both retryable errors in the Claude Admin API's project tags beta. On a `429`, wait for the number of seconds in the `retry-after` header, then send the request again. On a `503`, send the request again. After a `503` on a `POST` request, the change might already be in place, and a repeat leaves the same result.